An enablement manager named Priya is writing a one-page guide for new hires, and she needs an exact inventory of what arrives when a rep adds a certain sales plugin to Claude, including the address it talks to.

For the Humantic AI plugin, made by Humantic AI, Inc., the inventory has eight items. One is the Humantic AI connector, which connects to `mcp.humantic.ai`. The other seven are sales skills that rely on that connection:

- `buyer-read`
- `buying-committee`
- `expansion-play`
- `meeting-prep`
- `prospecting`
- `pursuit-plan`
- `sales-email`

The connector gives Claude access to Humantic AI for account research, people research, buyer signals and personalized email, and each skill applies that access to one selling task, such as preparing a meeting or writing an email. Priya lists the address and the seven names in her guide exactly as written.